**Do the breakouts in Anthropic's agent-sdk-workshop use a different architecture from the guided demo? The configuration looks nothing alike.**

The surface differs, but the pattern underneath is the same. Compare two functions in the repository: `build_options()` in `01-guided-demo/agent.py`, which serves the guided demo, and `_build_options()` in `02-breakouts/_shared/agent_base.py`, which serves the breakouts. Each one takes the configuration you supply and turns it into SDK options, and both finish by building the same `ClaudeAgentOptions` shape. Only the input varies: three booleans in the guided demo, and your lists in the breakouts. The `00-warmup` breakout suggests opening both files side by side, and seeing that match is the sign that you are ready for the main breakouts.